A hackathon has ended, and Wen, a site reliability engineer, is writing Go cleanup code to retire the Anthropic workspace that was set up for it. He types `client.Organization.Workspaces.Delete`, and the code does not compile.

The Anthropic Go SDK has no Delete method on `client.Organization.Workspaces`. The workspace methods there are `New`, `Get`, `Update`, `List` and `Archive`, and `Archive` is the one that fits Wen's goal. It needs only a context and the workspace ID string, with no params value. The request is a POST to /v1/organizations/workspaces/{workspace_id}/archive, not an HTTP DELETE, and the return type is `(*anthropic.Workspace, error)`.

```go
archived, err := client.Organization.Workspaces.Archive(ctx, workspaceID)
if err != nil {
	return err
}
// archived is *anthropic.Workspace
```